**Which API takes the zip for a custom skill: Files or something else?**

The Skills API takes it. A custom skill bundle for Claude Managed Agents (beta), meaning the directory with `SKILL.md` and its supporting files, uploads directly to the Skills API. It does not pass through the Files API. In the Python SDK, the files are an argument of the skill creation call itself:

```python
import anthropic
from anthropic.lib import files_from_dir

client = anthropic.Anthropic()

skill = client.skills.create(
    files=files_from_dir("example_skill"),
)
```

That call returns the `skill_*` ID that you later use to attach the skill to an agent. The bundle can be a zip archive or individual files. Amazon Bedrock agents don't use the Skills API and get their skills from folders.